**Did the helper run at all?**

Priya builds a pull request bot in TypeScript with the Claude Agent SDK. The reviews read fine, but she cannot tell whether Claude handed the work to her `code-reviewer` helper or answered directly.

That helper is a subagent, a separate agent instance that Claude invokes through the Agent tool. Each invocation shows up as a `tool_use` block in the messages streamed from `query()`. In TypeScript, `SDKAssistantMessage` wraps the Claude API message, so the blocks sit under `message.message.content`. Inside her `for await` loop over `query()`, Priya adds:

```typescript
const msg = message as any;
for (const block of msg.message?.content ?? []) {
  if (block.type === "tool_use" && (block.name === "Task" || block.name === "Agent")) {
    console.log(`Subagent invoked: ${block.input.subagent_type}`);
  }
}
```

Both names are checked because older SDK versions emitted `"Task"` and current versions emit `"Agent"`. Before Claude Code v2.1.63, `tool_use` blocks named the tool `"Task"`.